Claude for Government is FedRAMP High authorized, FedRAMP being a certification for cloud services. Anthropic states that FIPS 199 High Impact data and most CUI (Controlled Unclassified Information) can be processed in it. ITAR-controlled data is handled through another route: for that category, Anthropic directs customers to use Claude through Amazon Bedrock in AWS GovCloud (US).